When an agent in Claude Managed Agents gets an error result from `web_fetch`, or sees `web_search` results missing certain sites, the environment's network policy is one possible cause. Under `limited` (deny-by-default) networking, fetches to an unmatched host produce an error result and search results from unmatched hosts are omitted. Running on Anthropic's servers does not exempt these two tools. The setting that they are matched against is `allowed_hosts`.